Being logged in doesn't prove that a browser is in its owner's account. A person can be tricked into someone else's account, such as by following a sign-in link received by email, and connecting Claude at that moment would send every later Claude sign-in to the wrong place. Two precautions on the form that starts account linking in Sign in with Claude, a beta service, address this: print the account's verified email address on it, and refuse to let other websites frame it.